The general counsel of a small game studio sees the studio's trailer re-uploaded on a video platform. He wants to know what he must gather and decide before any removal request gets written.

Send mode of the takedown skill, in the ip-legal plugin of Anthropic's claude-for-legal repository, drafts a DMCA §512(c)(3) takedown notice:

```
/ip-legal:takedown --send
```

Its first four steps run in order. Step 1 identifies the copyrighted work. Step 2 identifies the infringing material and its location. Step 3 is the fair-use gate, where a rating of "debatable" or "likely" stops the draft and routes the matter to attorney review. Step 4 establishes the good-faith belief that the use is unauthorized. Confirming accuracy and agent authority, and then drafting, come afterward. The skill describes a takedown as a sworn statement under penalty of perjury that gets content pulled with no judicial review.